Halfway through refactoring a permit-tracking script, Wei finds that his assistant has stopped answering. It worked minutes ago, and now every request fails with a 403 error that says `Claude Code is not turned on for your organization`.

In a Claude Code session connected to Claude for Government, where Claude Code is in early access, this symptom means that the **Claude Code** switch was turned off while Claude Code was running. The switch is under Product availability on the **Config** page, and it can be turned off at the tenant, organization, or directory group level.

Wei reports the error to an administrator, who turns the switch back on at the level that turned it off. **Compare config across levels** on the **Config** page shows which level that is. Once the switch is on again, Wei's next request succeeds.